**Which headers and query params list chats touched since June 2025?**

*I have a Compliance Access Key for our Claude Enterprise org but can't work out the time filter.*

Send a GET to the Compliance API List chats endpoint with the key in `x-api-key` and `anthropic-version: 2026-10-21`. The filter is `updated_at.gte`, and it has to be paired with `order_by=updated_at`:

```bash
curl -G "https://api.anthropic.com/v1/compliance/apps/chats" \
  -H "x-api-key: $ANTHROPIC_COMPLIANCE_ACCESS_KEY" \
  -H "anthropic-version: 2026-10-21" \
  --data-urlencode "order_by=updated_at" \
  --data-urlencode "updated_at.gte=2025-06-01T00:00:00Z" \
  --data-urlencode "limit=100"
```

With no `user_ids[]` in the request, the query runs organization-wide. The key needs the `read:compliance_user_data` scope, and the response holds chat metadata rather than message content.